**Client ID only** is the Okta registration choice for the last step of setting up **Auto-connect with your identity provider** (`oauth.enterpriseManaged`) on a managed MCP server in Claude Desktop 20.10192.0 or later. The client with which users sign in to Claude Desktop, from `inferenceIdpOidc` or `bootstrapOidc`, is registered as an AI agent with that option. At any identity provider, the aim is to let this client request access to the connector's service without a client secret. Do this once every device has the Claude Desktop sign-in settings.